**What does an error body from the Plugins API look like, and what should I log from it?**

The Plugins API for Claude Enterprise uses the standard Claude API error shape. Log `request_id`, which you quote when contacting support. When one status has several causes that you'd handle differently, the error also carries `error.details.error_code`, plus `error.details.plugin_id` or `error.details.plugin_version_id` if the cause involves one:

```json
{
  "type": "error",
  "error": {
    "type": "invalid_request_error",
    "message": "...",
    "details": {
      "error_code": "plugin_name_taken",
      "plugin_id": "plugin_01Hq3vX8kZcN2mB7pR4tY9wL"
    }
  },
  "request_id": "req_018EeWyXxfu5pfWkrYcMdjWG"
}
```

Here the code says that the marketplace already holds the name, and `plugin_id` identifies the plugin holding it. Not every error includes these details, so read them as optional.